**Linux readiness check and the QEMU and UEFI firmware packages**

On Linux, where Claude Desktop is in beta, the Claude Desktop readiness check depends on the QEMU and UEFI firmware packages. The check is the standalone program that tests whether a device can run Claude's virtual machine, and it prints `Result: NOT SUPPORTED` for as long as those packages are absent. Installing the app brings them in by default:

```bash
apt install claude-desktop
```

A Linux device checked before that install can therefore fail because the packages aren't there yet.